"Gene mismatch" is an issue covered by the troubleshooting table in `label_transfer.md`, the scANVI label transfer reference in the scvi-tools skill of Anthropic's bio-research plugin. It concerns genes failing to line up between the reference, which is the annotated dataset, and the query, which is the new dataset awaiting cell type labels. The file gives different gene naming as the cause and lists "Convert gene IDs" as the solution.